Samuel, a contractor building an invoicing tool in Python, has spent the morning asking his client's IT desk for a secret key so he can call Claude. The desk replies that the company reaches Claude through its Google Cloud project and that nobody was ever issued one.

No key is missing. Claude Models on Google Cloud (Anthropic managed) doesn't use API keys, so Samuel needs no Anthropic API key. Access goes through Google credentials: his account needs `roles/claude.user` on the project, and he signs in locally with `gcloud auth application-default login`. He also sets `ANTHROPIC_GOOGLE_CLOUD_PROJECT` and `ANTHROPIC_GOOGLE_CLOUD_WORKSPACE_ID` in his terminal. The Python client then resolves his Google credentials itself:

```python
from anthropic import AnthropicGoogleCloud

client = AnthropicGoogleCloud()
```

What he should request from the admin is the workspace ID, plus the role grant if he can't make it himself.